After a prompt change, a travel itinerary agent on Claude Fable 5.1 stopped stalling on permission questions. Then a tester typed "plan a weekend in Portland," and the agent picked Oregon without asking whether Maine was meant.

The change was Anthropic's autonomy block, the system prompt addition that starts "You are operating autonomously" and tells the model that the user cannot answer questions mid-task. It reduces needless check-ins, and it has a cost: Claude Fable 5.1 can also become less likely to ask about requests that are ambiguous. Developers are advised to measure that trade-off on their own tasks.

For the travel product, that means running a set of deliberately unclear requests with and without the block and comparing how often the model asks. If certain confirmations turn out to be essential, a sentence listing them can follow the block's opening statement that the user isn't watching.